**Briefing: what you are approving after the baseline run in the single agent loop kit**

This briefing is for the person overseeing a migration with the single agent loop kit (anthropics/single-agent-loop-kit), a reference implementation for moving a router and its specialist subagents toward one agent loop. Step 1: Baseline scores the current system and ends with a check-in that needs your answer.

*The proposal.* In the Recommend part of the check-in, Claude picks the first change from the worklist. It tells you why it chose that one and what the baseline results say about it, for example which failing task the change ought to fix.

*The cost.* A change is scored with eval runs, and those runs use tokens. The recommendation therefore includes a token estimate for each run the change needs. One answer from you covers both the change and those runs.

*The exception.* A chain is a set of agents that run together in production, and the eval catches a dropped handoff only on a chain it has a task for. If some chains are uncovered, Claude recommends something else first: add tasks for them and run those tasks on the unchanged system. Their token estimate comes with that recommendation.

*The sequence.* Your answer comes before any edit, because the step instructs Claude not to start changing the system until you reply. Claude then ticks "Main eval agreed and baseline measured" in the status list of the plan.